# Troubleshooting: a region's customer-owned storage reads `failed`

**Applies to:** the Claude API's Google-managed data controls (beta, header value `google-managed-data-controls-2026-09-01`). They hold a user profile's encryption key and storage bucket settings for Claude on Google Cloud's Agent Platform.

**Symptom.** A Cloud Storage bucket is configured for a region such as `eu`, and that region's entry under `storage.status` shows `type: "failed"` (`BetaGoogleManagedStorageRegionFailed`).

**Meaning.** The region stopped retrying verification before the configured bucket passed. If the bucket was meant to replace an earlier one, `effective_bucket` still names the previous bucket. It is `null` when the region applies no bucket.

**Diagnosis.** Read the region's `failed_checks` array, which lists the checks that the last reported verification attempt failed. Every entry is a `BetaGoogleManagedStorageFailedCheck` with three fields:

- `check` identifies which check failed, for example `label_mismatch` or `grant_mismatch`.
- `message` says what failed and, where the end customer can fix it, what to change.
- `role` is filled in when the check is about one of the accounts that Anthropic uses to reach the bucket. It gives that account's kind of access: `ingest`, `read`, `maintenance`, `media_erasure` or `verify`. Any other check has `null` here, and Anthropic may add values.

**Fix.** Have the end customer, who owns the bucket, make any change that `message` describes. The region has stopped retrying, so verification must then be restarted: send the region a bucket again by updating the data controls object. The same bucket is acceptable, so a corrected bucket does not need to be replaced with a new one.